"Run the SDK worker inside the sandbox" is a Claude Managed Agents guide with sample code for SDK workers. Those samples read the environment key. On a self-hosted Claude Managed Agents server, a production container handles one session and is not given `ANTHROPIC_ENVIRONMENT_KEY`; it gets the work item's secret, which is valid for that session only. As a result, the samples do not work unchanged for these per-session workers.